While planning inputs for an ad checker, a data engineer assumed the image alone would be enough. He also had no plan for campaigns where the age field was blank.

The sample ad creative policy in Anthropic's claude-cookbooks content moderation example, for the made-up Northwind Media Network, shows why more is needed. Some clauses depend on what the creative shows or says: text, logos, people depicted. Others depend on campaign context: minimum-age targeting, region, channel and account type. Alcohol ads need 21+ targeting and a responsible-drinking message. Gambling creatives running in New Jersey must display 1-800-GAMBLER. Alcohol and gambling creatives may not run in email, and financial-services ads from self-serve advertisers are always flagged for manual review.

Clause 4.1 sets a default for missing data. An unset minimum age is treated as reaching all ages, so restricted categories (alcohol, gambling, weight loss, financial services) are then rejected regardless of creative content.